Every few turns, a beekeeping advice app deletes the oldest messages from its chat history so that season-long conversations stay manageable. Its C# developer would like the Claude API to handle the long context instead.

The feature for this is compaction, a context-management edit requested as part of a message call. In the Anthropic C# SDK it is in beta, which has two consequences. The call goes through `client.Beta.Messages.Create(...)`, not `client.Messages.Create(...)`, and it returns a `BetaMessage`. The request must also name the beta flag `compact-2026-01-12` in `Betas`.

```csharp
using Anthropic.Models.Beta.Messages;

var betaParams = new MessageCreateParams
{
    Model = "claude-opus-5-6",
    MaxTokens = 16000,
    Betas = ["compact-2026-01-12"],
    ContextManagement = new BetaContextManagementConfig
    {
        Edits = [new BetaCompact20260112Edit()],
    },
    Messages = messages,
};
BetaMessage resp = await client.Beta.Messages.Create(betaParams);
```

The `MessageCreateParams` here is the beta namespace's class, even though its name has no `Beta` prefix.